To build the address that an Owner enters for a tunneled connector in claude.ai, put the route name at the front of the hostname and the server's path at the end. For a private Model Context Protocol (MCP) server with route `docs` and path `/mcp`, the result is `https://docs.abc123.tunnel.anthropic.com/mcp`. The middle part, `abc123.tunnel.anthropic.com`, is specific to that Claude Enterprise MCP tunnel and is called its tunnel domain.